**Q: Why does a self-hosted worker want both an ID and a key? Seems redundant.**

They do different jobs. In Claude Managed Agents (beta), the environment ID selects which environment's queue the worker serves, and the environment key authenticates the worker to that queue. A worker for a `self_hosted` environment needs both.

The `ant` CLI accepts each value as a flag or as an environment variable on the worker host:

```bash
# As flags
ant beta:worker poll --environment-id "<id>" --environment-key "<key>"

# As variables
export ANTHROPIC_ENVIRONMENT_ID="<id>"
export ANTHROPIC_ENVIRONMENT_KEY="<key>"
ant beta:worker poll
```

When the poller runs with an `--on-work` script, it passes both variables along to that script.